To cache prompt prefixes from TypeScript against the Claude API, send the request through the standard messages method:

```typescript
client.messages.create(/* ... */);
```

No beta path is needed for prompt caching. Code that still says `client.beta.promptCaching.messages.create(/* ... */)` usually comes from an outdated example or was written before the Anthropic TypeScript SDK was upgraded. Such code is what typically produces `TypeError: Cannot read properties of undefined (reading 'messages')`, and removing `beta.promptCaching` from the call corrects it.